Teaching Claude Cowork how you work and capturing what your team knows are two separate goals, and the Claude Academy course "Introduction to Claude Cowork" matches each to a different feature. For your own way of doing things, the course points to skills. For encoding the expertise of a team, it points to plugins. The matching lessons, found under "Make Claude Cowork yours", are "Skills: Teach Claude Cowork your way" and "Plugins: Encode your team's expertise".